A theater's box-office site, written in PHP, lets Claude check seat availability. Its developer wants to log the current output limit on every turn, sometimes change the conversation, and know which calls have side effects.

The PHP SDK's tool runner for the Claude API, in beta, runs tools and appends each tool-call turn automatically. It exposes its state through three methods. `getParams()` reads, while `setMessagesParams()` and `pushMessages()` modify.

```php
foreach ($runner as $message) {
    $limit = $runner->getParams()['maxTokens'];
    echo "Current limit: {$limit}\n";
}
```

This loop only reads, so the runner keeps appending as usual. Calling either setter inside `foreach ($runner as $message)` cancels the automatic append for that iteration, and the conversation continues from the state you set. If the turn should count, your code must add the assistant message and tool result. Call setters conditionally so the loop can still exit when no tool calls remain.